**Need an Ory webhook handler in my own app. Which skill in the Ory plugin for Claude Code?**

Use ory-build-integration. This skill in the Ory Agent Plugin wires an Ory Network integration into your own application, following the template patterns from ory/integrates. Its description says to use it when a user wants to add an Ory integration to their app, and it gives an Action webhook handler as an example of such an integration. Note that the target is your application. A separate skill in the same plugin, ory-contribute-integration, handles the case of contributing a new integration to the public ory/integrates repository.